A biologist who runs sequencing pipelines assumes that a Model Context Protocol (MCP) group about scientific computing must be meant for physicists and their simulations. He hesitates to describe his needs, thinking they are too specific to his field.

The MCP Scientific Computing Interest Group wants input from his discipline. Cross-domain use-case determination is in its scope: it collects requirements from physics, chemistry, biology, earth and climate science, astronomy, and engineering. It then identifies the requirements that recur across these domains. If his pipeline needs turn out to match those of an astronomer or a civil engineer, that overlap is what the group sets out to find. Participation is open to anyone, so he can post his requirements in the #scientific-computing-ig channel on the MCP Contributors Discord.